During testing, a QA analyst named Lukas clicks a payment reminder button three times because nothing tells him it is already running. He also wants fuller details on the button without crowding its text.

The `ActionButton` component in the Actions Specification (v2) of the Claude Agent SDK email-agent demo covers both points. It renders an action instance, a pre-filled operation suggested by the agent. The button's text is `action.label`, and `action.description` goes into its `title` attribute. While the optional `loading` prop is true, the button is disabled and shows "..." in place of the label. The relevant TypeScript lines are:

```typescript
<button
  onClick={() => onExecute(action.instanceId)}
  disabled={loading}
  title={action.description}
>
  {loading ? "..." : action.label}
</button>
```

The busy state appears only when the parent passes `loading` as true.